A data scientist at an insurance startup wants scripts that Claude runs to call her own pricing lookup tool directly. She also wants to know whether a given model can run code at all. These are two separate questions, and the Anthropic Terraform provider's `anthropic_models` data source answers them in two separate attributes of each item.

`capabilities.code_execution` tells whether code that the model runs in the code execution tool can call the request's other tools. Programmatic tool calling works this way, as does dynamic filtering for web search and web fetch. Its `supported` Boolean answers her question about the pricing lookup.

Support for the code execution tool itself is reported in `server_tools.code_execution`, also under `capabilities`. Reading `capabilities.code_execution` as "this model can run code" confuses the two, so she checks each attribute for its own question.